**Recognizing a client tool call in a Claude API response**

To run a tool that Claude requested, your application needs to know which tool, with what arguments, and under which identifier. A Messages API response supplies these as `name`, `input` (an object) and `id` (unique to the block, like `toolu_01A09q90qw90lq917835lq9`). There may be one such block or several. The signal is the string `tool_use`, which appears as the response's `stop_reason` and as each block's `type`. In Python, given a `response`:

```python
if response.stop_reason == "tool_use":
    for block in response.content:
        if block.type == "tool_use":
            print(block.id, block.name, block.input)
```